The Claude Code Base Action, which runs Claude Code in GitHub Actions, produces four outputs. `conclusion` reports the execution status as 'success' or 'failure'. `execution_file` is the path to the JSON file holding the Claude Code execution log. `structured_output` is a JSON string of structured output fields, available when `--json-schema` is provided in the `claude_args` input. `session_id` is the Claude Code session ID, which can be used with `--resume` to continue the conversation.